**Skill ID or version: the first argument for skill version calls**

Adding a version to a skill or listing its versions starts from the skill's ID, whereas reading or removing one version starts from the version itself. A new or fetched version comes back as `BetaSkillVersion`, a listing as `BetaSkillVersionsPageCursor`, and a removal as `BetaDeletedSkillVersion`. The Anthropic TypeScript SDK groups these beta calls under `client.beta.skills.versions` as `create`, `list`, `retrieve` and `delete`. Read `client` as the SDK client and `params` as request parameters.

```ts
// POST and GET /v1/skills/{skill_id}/versions
client.beta.skills.versions.create(skillID, { ...params });
client.beta.skills.versions.list(skillID, { ...params });
// GET and DELETE /v1/skills/{skill_id}/versions/{version}
client.beta.skills.versions.retrieve(version, { ...params });
client.beta.skills.versions.delete(version, { ...params });
```